`_redact_body` and `SecretStr` are the two tools that the CLAUDE.md contributor guide of anthropics/anthropic-sdk-python, Anthropic's Python SDK, names for handling secrets. `_redact_body` is used to redact the bodies of token endpoints, and `SecretStr` is the type in which tokens are held. Both serve one rule in the guide: secrets stay out of exceptions, logs and reprs.